**When more SDK retries change nothing**

The Anthropic Python SDK retries connection errors and statuses 408, 409, 429 and 500 or above, so a call that returns HTTP 200 gives it nothing to retry. That matters for a concurrent benchmark run on the Messages API whose transcripts show `too_many_requests` from a tool: every such call succeeded at the HTTP level. Running fewer requests in parallel, or asking Anthropic support to raise the tool rate limits, is what addresses this condition, known as server-tool throttling.